**Does the Kubernetes version of the self-hosted Agent Proxy need a different kind of key than the VM one? Also, a colleague offered to paste it in for me if I send it over.**

There is no separate procedure: when the self-hosted Agent Proxy runs in a Kubernetes pod, you issue its key exactly as the VM setup steps describe. Handle the key yourself, though, instead of sending it to your colleague. Type or paste it only in your own terminal, and only into a prompt that reads input without echo, so the characters don't appear on screen. A shell prompt such as `read -rs KEY` reads the key that way, and its value can then be piped into a new Kubernetes Secret.